**Before I add the Remote connector to Claude, I'd like to know which of its tools deal with personal details and bank accounts. What are they called?**

Six of the tools in the Claude marketplace listing for Remote MCP, Remote's connector for its global employment infrastructure, concern personal and banking data:

- `get_personal_information`
- `get_home_address`
- `get_emergency_contact`
- `get_default_bank_account`
- `list_bank_accounts`
- `get_employee_personal_info`

Going by their names, two of them cover banking: `get_default_bank_account` and `list_bank_accounts`. The other four cover personal details, including a home address and an emergency contact. Note that `get_personal_information` and `get_employee_personal_info` are listed as two separate tools despite their similar names.